**Design note: where the trust boundaries sit when self-hosted Claude Managed Agents use Git**

Giving an agent a repository raises three questions: who holds the credential, what the agent can overwrite, and who can steer it. Self-hosted Claude Managed Agents answers each one in a different place.

*The credential stays outside the sandbox.* The sandbox is the environment where a session's agent works, and a session can begin with a repository already cloned there. You supply the repository's HTTPS URL and an access token in a `github_repository` resource at session creation, whichever Git host you use. Your self-hosted server sits between the sandbox and the host, relays the Git traffic, and adds the token in transit. The token never enters the sandbox.

*Reach is set in the server's YAML settings file.* Sessions can use only hosts that you list, and agents can push only to branches that you list. Edits need to be applied.

```yaml
git:
  allowed_hostnames:
    - github.com
  allowed_push_refs:
    - refs/heads/agent/
```

The trailing `/` extends the entry to every branch beneath it: `agent/fix-tests` qualifies and `main` does not. Without `allowed_push_refs`, access is read-only.

*History is protected by the Git host alone.* On any allowed branch an agent can force push, which can erase that branch's history. The host is the only party able to block this, so important branches need protection there.

*Committers can steer the agent.* Skills in a repository's `.claude/skills` directory act as instructions, so anyone with commit rights can instruct the agent. Review who those people are before attaching the repository. Setting `git.repository_skills` to `false` does not close this path. It stops the server from pointing agents to the skills, but agents can still read them.